**Reference card: choosing an advisor model for your current executor**

The advisor tool on Claude Platform (beta, header `advisor-tool-2026-03-01`) involves two models. The *executor* generates the response, and the *advisor* is a higher-intelligence model that the executor consults for strategic guidance. Start from the model you run today.

| You run today | Advisor to add | What to expect |
| --- | --- | --- |
| Sonnet, on complex tasks | Opus | Total cost similar or lower |
| Sonnet, on complex tasks | Claude Fable 5.2 | The maximum quality lift |
| Haiku, wanting more intelligence | Opus or Fable | Costlier than Haiku alone, cheaper than moving the executor to a larger model |

These expectations are task-dependent, so test them on your own workload.

**Supported model IDs**

The tool supports `claude-haiku-5-5` and `claude-haiku-4-5-20251001` from the Haiku family. From Sonnet it supports `claude-sonnet-5-6`, `claude-sonnet-5-5`, `claude-sonnet-5` and `claude-sonnet-4-6`. The Opus models are `claude-opus-5-6`, `claude-opus-5-5`, `claude-opus-5`, `claude-opus-4-8`, `claude-opus-4-7` and `claude-opus-4-6`. Fable is represented by `claude-fable-5-2`, `claude-fable-5-1` and `claude-fable-5`, and Mythos by `claude-mythos-5-2`, `claude-mythos-5-1`, `claude-mythos-5` and `claude-mythos-preview`.

**Pairing**

The two models you pick have to form a valid executor and advisor pair, so confirm compatibility for the exact IDs and not just the families.

**Visibility of the advice**

The choice of advisor also affects what your application can inspect in the `advisor_tool_result` block. Advice from `claude-opus-5-6` is encrypted and readable only by the executor. Choose `claude-opus-4-8` when you want to read the advice yourself.